Settings files at a greenhouse climate-control startup are committed to Git, so its developer hesitates before connecting a Docker Compose install of self-hosted Claude Managed Agents to HashiCorp Vault. He doesn't want the secret half of the login in that file.

The `approle` login method keeps it elsewhere. The role ID goes in the settings, and the server reads the secret ID from a file:

```yaml
secret_store:
  type: hashicorp_vault
  address: https://vault.internal:8200
  prefix: cma-server/prod/
  approle:
    role_id: <role-id>
    secret_id_file: /run/vault/secret-id
```

This method works with Docker Compose, on a host, or with the server Helm chart, and it must be the only login method set. The server writes its agents' vault credential secrets under `prefix`. To grant that access, replace the placeholders in the release archive's `iam/hashicorp-vault-policy.hcl` and attach the policy to the identity that the server runs as.